**`API_TIMEOUT_MS` and missing response headers in Claude Code**

`API_TIMEOUT_MS`, which defaults to 10 minutes, bounds how long Claude Code's retry waits when the API sends no response headers. Version 2.1.261 (September 4, 2026) made the retry wait up to that value instead of another 3 minutes. The messages shown in this situation were improved as well, so that they say what to change.